Hannah, a graduate student, wants bulk mail out of her inbox and no longer counted as unread, and she can't decide whether she wants to hear about each one. The `auto_archive_newsletters` example listener in the email-agent demo of Anthropic's claude-agent-sdk-demos repository covers both wishes. A listener is a TypeScript script whose handler receives the incoming email and a `context` object with action methods. Once an email is recognised as a newsletter, the example calls `context.archiveEmail` and then `context.markAsRead`, each with the email's `messageId`. It finishes with a `context.notify` message at `priority: "low"` that names the subject. That notification is optional. Hannah can keep it while she checks what gets filed, or remove the call for silent archiving.

```typescript
await context.archiveEmail(email.messageId);
await context.markAsRead(email.messageId);

// Optional: remove for silent archiving
await context.notify(`📦 Auto-archived newsletter: "${email.subject}"`, {
  priority: "low"
});
```